Scribe MCP is a listing in the Claude marketplace, found at claude.com/marketplace/plugins/scribemcp. Its one-line description reads "Connect work optimization insights, mapped workflows, and Scribe guides," and those three kinds of Scribe material are what it links to Claude. The page carries an "Add to Claude" button and lists the tools the connection exposes.